# Second effects: Claude Desktop keys that do more than their names say

Several managed-configuration keys of Claude Desktop on third-party (3P) deployments carry a consequence beyond their main purpose.

**`toolSearchEnabled`** controls tool search, the loading of MCP tool definitions only when Claude needs them. On Foundry, and on Vertex AI, Bedrock or Bedrock Mantle with a base URL, the same key also switches the other betas of Claude Code.

**`disableDeepLinkRegistration`** (boolean, default false, since version 1.6889.0) keeps external apps and websites from launching Claude Desktop with claude:// links. Signing in to a connector that a plugin brings ends by returning through such a link, so the Claude tab stops offering that sign-in once the key is on.

**`disableDeploymentModeChooser`** hides Claude.ai sign-in. In an MDM profile it also keeps the profile in charge, something that a value coming only from the bootstrap server does not achieve. With the key absent, a user can sign in to Claude.ai under an organization that configures Claude Desktop in the Admin Console, and the device mostly adopts that organization's configuration at that launch and later ones. Listing organizations in the profile's `forceLoginOrgUUID` restricts the move to those organizations.

**`deploymentMode`** (since version 4.16336.0) chooses between the third-party setup (`3p`), Claude.ai (`1p`) and the user's choice (`any`). When an MDM profile sets `3p` or `1p`, a move to an Admin Console organization is blocked. The value is not locked in a user's own saved configuration, where the user can edit it.

The last two keys share one more effect. Take an MDM profile whose only content is app-behavior keys such as `disableAutoUpdates`. Once it gains `disableDeploymentModeChooser`, or `deploymentMode` at `3p` or `1p`, that profile becomes the entire configuration of the device.